**Q: Once I've got my `ZoomCobrowse` instance, how do I actually kick off a session, and what do I get back from it?**

Use `startSession()` and await it. The Cobrowse SDK API reference in the partner-built Zoom plugin, from Anthropic's knowledge-work-plugins repository, shows the call on an instance named `cobrowse`:

```javascript
const session = await cobrowse.startSession();
// Returns: { pin: string, sessionId: string }
```

The method starts a cobrowse session, and the awaited result is an object with two fields. `pin` is a string, and `sessionId` is a string as well. After the call, your code reads them as `session.pin` and `session.sessionId`.